If a person in Slack @-mentions Claude, replies to it, or asks it for a reminder, the spend for that thread is filed under **Engaged** in Claude Tag's analytics. Work that recurs on a schedule goes under a different label, **Scheduled**. A request for a reminder thus counts as Engaged even though it involves a later time. Both labels appear in the split of channel spend by kind of work at `claude.ai/analytics/claude-tag`.